Hana, Primary Owner of a marketing agency's Claude Team plan, exported the organization's data so she could keep the artifacts a departed designer had made in Claude. Looking through the export, she found links where she expected the artifacts themselves, and a few of them wouldn't open.

That is how an organization data export works on Claude Team and Enterprise plans. A removed user's artifacts are listed as links, not as copies. Private artifacts may not open for Hana, and every one of the links stops working once the user's account is deleted. The export therefore doesn't preserve the artifacts on its own. If Hana intends to ask Anthropic Support to permanently delete the designer's account, she should look at the links she can open beforehand, because deletion is irreversible.